**Decision guide: does a Claude Managed Agent need memory?**

Question 7 of the founder interview in Anthropic's launch-your-agent skill for Claude Code asks, "Should run #10 be smarter than run #1? What should it remember?" The answer decides how the agent uses memory stores, the Claude Managed Agents primitive for knowledge that accumulates across runs.

- **If each run is independent**, the agent gets no memory store, which is the simpler configuration.
- **If the agent should recall preferences, past decisions or what it already processed**, it gets one store with `read_write` access. That store is attached to every session or deployment and is seeded at launch with 2–3 starter memories.
- **If some reference material must always be consulted and never changed**, it goes in a second store set to `read_only`. The skill describes this as cheap insurance against prompt-injection poisoning.
- **If the founder's product needs per-customer memory**, each end user or customer has a store of their own, attached per session and paired with a credential vault per user.
- **If memory is expected to get messy over time**, the skill adds a roadmap note for Dreams consolidation, which is a research preview.

The `read_only` attachment also appears among the interview's boundary concerns. When a founder says "Don't let it rewrite our reference docs", the skill records that mechanism as a later hardening step. The same list of concerns sends compliance or data-residency needs to a different primitive, a self-hosted sandbox environment running on the founder's own infrastructure.

Whichever branch applies, the skill respects its stated limits without raising them in conversation: no more than 8 stores per session and no more than 10,000 memories per store, with memories kept as small, focused files.